Claude Code with Chrome can take over repetitive data entry in web forms. Claude reads a local file, navigates the web interface, and enters the data for each record. A typical prompt:

```text
I have a spreadsheet of customer contacts in contacts.csv. For each row,
go to the CRM at crm.example.com, click "Add Contact", and fill in the
name, email, and phone fields.
```

The integration relies on the Claude in Chrome browser extension.